**Q: Claude Opus 5.5 token prices?**

Input costs $4 per million tokens and output costs $20 per million tokens on Claude Opus 5.5. Both rates are 20% lower than the rates for Claude Opus 5. As a worked example, a job that sends one million input tokens and receives one million output tokens comes to $24 at these prices. Fast mode, a research preview, is billed separately at $8 and $40 per million tokens, and cache reads on Opus 5.5 have their own price of $0.20 per million tokens.